The `name` of a `tool_use` block is where the Claude API's computer toolset (`computer_toolset_20260801`) states the desktop action. It holds a member tool, one of the toolset's individual actions, such as `left_click` or `type`, and the block also carries `"toolset_name": "computer"`. With its other fields left out, a call looks like this:

```json
{"type": "tool_use", "name": "left_click", "toolset_name": "computer"}
```

The earlier `computer_20251124` tool works differently and puts the action in `input.action`.